**Q: Quinbook plugin: what can Claude look up with it?**

Four kinds of data: slots, orders, coupons and contacts. Those are the areas covered by the read tools of the Quinbook plugin, an MCP server in the Claude marketplace that exposes the API of the quinbook ticketing system. Read tools retrieve information, and the plugin's listing names them separately from its write tools, which cover the cart, the order lifecycle and contacts. Contacts therefore appear on both lists, while slots and coupons are named only among the read tools.